A business owner who hears that no duplicates were found needs to know which records that result covers. For this reason, once a duplicate scan of a Xero ledger is finished, Claude is told to say what it examined, namely "bills and invoices, not bank lines". The rule appears in the gotchas reference of Anthropic's month-end-prep skill, in the small-business plugin, which points to the skill's `xero-reconcile.md` file for the mapping.